A museum's IT volunteer, Graham, is wiring up desktop control so that an agent can open catalog files from their icons. One incoming request for a double-click has no position in it, and he wonders whether it is malformed.

It is valid. In the Claude beta Messages API, `BetaComputerDoubleClickInput` is the input for the computer toolset's `double_click` tool. The tool double-clicks the left mouse button at the specified (x, y) pixel coordinate, or at the current cursor position if `coordinate` is omitted.

Graham's handler needs two paths. When the input includes `coordinate`, it double-clicks the left button at that pixel. When `coordinate` is missing, it double-clicks wherever the cursor already is. The browser toolset also has a tool named `double_click`, so he identifies this one by `toolset_name: "computer"` on the tool use block.